**Q: My team keeps our marketing and sales numbers in Coupler.io data flows. I assumed the Coupler.io plugin for Claude only handles marketing data. Is that right?**

No, its scope is wider than marketing. The Coupler.io plugin connects Claude to your Coupler.io data flows, and through that connection you can analyze multi-channel marketing data along with financial, sales, e-commerce and other business data, all within Claude. Your sales numbers are therefore in scope as well as your marketing ones. The Claude marketplace listing for the plugin also says that you can query metrics in three named areas (marketing, sales and finance), drawn from hundreds of sources.